**Where a second attempt begins**

Suppose the second tunnel client failed during a Docker Compose connect token replacement for a Claude Enterprise MCP tunnel, and you have since removed it and fixed the problem. Resume from the top of the switch, not from the step that launches another client. A second client reads the token in `data/connect-token`, and that file may hold the old token if you restored it during recovery. The step to start from is **Store the new token**.